**Q: I'm parsing Notion blocks for the first time. Is there a set of fields I can count on finding in every one?**

Yes. The Notion API reference in the notion-api skill of Anthropic's claude-tag-plugins repository says every block has `object: "block"`, an `id`, a `type`, `has_children`, `created_time` and `last_edited_time`. A block also has one more key whose name is the value of `type`, and that key holds the payload, the block's type-specific content. A block whose `type` is `paragraph` keeps its content under `paragraph`, and a `code` block keeps it under `code`. A parser can therefore read `type` first and use that string to look up the payload. When `has_children` is `true`, the nested blocks come from `GET /blocks/{id}/children`.